Session totals tell the developer of a lab-equipment troubleshooting agent that long chats cost more, but not which model calls drive the tokens or how much input comes from cache.

Claude Managed Agents gives that detail per request. The `span.model_request_end` event contains a `model_usage` object meant for cost tracking and efficiency analysis:

```json
{
  "type": "span.model_request_end",
  "id": "sevt_456",
  "is_error": false,
  "model_request_start_id": "sevt_123",
  "model_usage": {
    "cache_creation_input_tokens": 0,
    "cache_read_input_tokens": 6656,
    "input_tokens": 3571,
    "output_tokens": 727
  },
  "processed_at": "2026-04-07T04:11:32.189Z"
}
```

Logging the four token fields for each request shows where usage climbs. In this example, 6656 tokens were read from cache and none were written to it. `is_error` lets the log separate failed requests, and `model_request_start_id` ties the record to the request's start. When converting tokens to money, remember that the price of a cache read differs by model.